**Why does the Claude Tag API care whether Claude is switched on before I remove a channel? And is that rule absolute?**

It protects channels that people are still using. The Claude Tag API (beta, Claude Enterprise organizations only) usually refuses a removal while Claude is on, and removal is irreversible. The normal route is to find the channel's `slch_` ID, set `enabled` (C# and Go: `Enabled`) to `false`, check what the channel inherits, and then send the delete request.

The rule has an exception. Under a restricted compliance configuration, such as zero data retention, you can't change `enabled`. There, the first step is only to find the `slch_` ID, and the removal works even while Claude is on.